**Subagents can state things confidently that they never checked. Does Anthropic's orchestration mode example for the Claude API guard against unverified claims?**

The guard is in the schema of `report_findings`, the custom tool that subagents call to return their results. A claim can't be submitted alone, because every object in the `findings` array has three required fields. In the Python version:

```python
"required": ["claim", "evidence", "severity"],
```

`claim` holds the finding in a single sentence. `evidence` says how that finding was verified, and the field description names a file, a line, or command output as the forms it can take. `severity` rates the finding. Each result therefore asks for a pointer to whatever supports it, which a reviewer can follow up.